**`claude_science_featured_skills_enabled_list_changed` and `claude_science_featured_skills_disabled_list_changed`**

The first of these update types records a change to the list of featured skills individually turned on for members in the standalone Claude Science desktop app; the second covers the list of those individually turned off. Both occur in the `updates` array of a `ClaudeOrganizationSettingsUpdated` activity returned by the Claude API's `GET /v1/compliance/activities`. Their optional `current_value` and `previous_value` are arrays of skill id strings, where null or an empty list means none.

```json
{
  "type": "claude_science_featured_skills_enabled_list_changed",
  "current_value": ["<skill id>"],
  "previous_value": null
}
```